An expired sign-off puzzles a developer at a seed-catalog retailer: the log says it ended, but today's results still display it with the old timestamp. She wonders whether that is a bug.

It can be a Match in the Compliance API's Security posture check. When the newest stored activity is `lapsed` with `accepted_risk`, the response agrees if `attestation` is `null`, or if it has the earlier activity's time with `state` `check_passing` or `setting_changed`. A `lapsed` activity with `completed` or `control_failed` is stricter and matches only a `null` `attestation`.

Two more cases need no action. A newest `cleared` activity matches a `null` `attestation`, and so does having no stored activity at all. Both have one exception: `status` `failed` together with a `null` `current_value` is a Look into, because it means the store lacks an attestation as Failed (`control_failed`).